**Lab exercise: finding a fast configuration for a ticket router on Claude Sonnet 5**

**Setup.** A router reads support tickets and assigns each to a queue. It ran on Claude Sonnet 4.6 with thinking off, and latency matters. Prepare two ticket sets, one simple and one moderately complex, and record latency and accuracy for each Claude API configuration below.

**Configuration A: thinking off.** Claude Sonnet 5 thinks adaptively by default, so turning thinking off entirely takes an explicit setting:

```text
thinking: {type: "disabled"}
```

**Configuration B: thinking on, `low` effort.** Omit the `thinking` field and set the effort parameter, which trades capability for speed and cost, to `low`. Thinking on at a lower effort level is the suggested experiment for workloads that ran Claude Sonnet 4.6 with thinking off.

**Configuration C: B plus guidance.** Add this line:

```text
This task involves multistep reasoning. Think carefully through the problem before responding.
```

**Configuration D: `high` effort.** Run the complex set only.

**What to look for.** Claude Sonnet 5 holds strictly to its effort level, most of all at the low end. At `low` and `medium` it keeps to the request and adds nothing beyond it, which favors latency and cost. The `low` level is intended for short, scoped tasks and latency-sensitive workloads that are not intelligence-sensitive, so watch the complex set for under-thinking. If reasoning there is shallow, the preferred remedy is `high` or `xhigh`. Configuration C applies when latency forces the router to remain at `low`.